A design engineer wants several geometry alternatives for a bracket, but the plant's CAD system isn't connected. In Claude for Manufacturing, `design-space-explore` cannot generate variants unless Autodesk Fusion is live or a custom CAD connector is live. Rather than guess, the skill names exactly what is needed, quoting the plugin's `custom-connector/reference/known-systems.md`.

Two related skills respond differently to the same gap. `rfq-to-quote` skips its design step, and its hours fall back down the ladder, with a label saying so. `trade-study-report` is unaffected and can still be used. So the engineer can still get a quote and a trade study without a CAD connection, but variant generation waits until Fusion or a custom CAD connector is live.